87,000 annualized hours is the time saving that Anthropic's case study attributes to the 37 "digital workers" at MVB Bank. The figure covers all 37, and 30 of those run on Claude. A digital worker, in MVB's usage, is a reusable tool that takes over routine manual work. According to the case study, the recovered hours returned to employees, who could spend them on customers and on work of greater complexity.